The final step of Task 4 (Chart Generation) in the initiating-coverage skill, in `anthropics/financial-services`, packages the output into one zip file. The archive holds all the chart files together with `chart_index.txt`, a text file that lists all charts with descriptions and categories. Its name follows the pattern below, and the skill's own example is `Tesla_Charts_2024-10-28.zip`.

```
[Company]_Charts_[Date].zip
```